**When Zoom live transcription fails to start on Windows**

Host permission is the possible cause that the Zoom plugin's Windows Meeting SDK example (anthropics/knowledge-work-plugins) points to when automatic speech-to-text does not start. The example words this as a possibility, "May need host permission", and places the remark where the returned `SDKError` differs from `SDKERR_SUCCESS`. At that point it prints "Failed to start transcription: " followed by the error value. The call in question, which starts the live transcription service, is `StartLiveTranscription()` on the caption interface `IClosedCaptionController`.

```cpp
SDKError err;
err = g_captionController->StartLiveTranscription();
if (err != SDKERR_SUCCESS) {
    std::cerr << "Failed to start transcription: " << err << std::endl;
    // May need host permission
}
```